**I've answered the Safety Case. Can I detach the bucket right away?**

*One case on this workspace still shows as open, but my response file is submitted. We're on EFS with our own S3 bucket and want to remove it this afternoon.*

Wait for the case to close. Enterprise Frontier Safeguards (beta) needs two things before you change or remove a workspace's customer-owned Amazon S3 bucket: respond to the workspace's open Safety Cases, and wait until they close. You've done only the first.

If you change or remove the bucket ahead of that, Anthropic might not read your response file. The order is the same for swapping to a new bucket as for taking the bucket off the workspace altogether.